**The response ended before the advice arrived**

Consider an application that finds a `server_tool_use` block named `advisor` in Claude's response but no `advisor_tool_result` to match it. The executor model asked the stronger advisor model for guidance, and that consultation is still outstanding. Resuming the turn makes the advisor run. Provided none of the application's own tools is waiting on a result in that turn, the Messages API marks this state of the beta advisor tool with `stop_reason: "pause_turn"`.